Using message threads, the beta server-side conversation feature of the Claude Messages API, does not transfer ownership of the history to the server. The application is still the source of truth. Store every message yourself, and write the replay path, which resends the full conversation in a new create request, from the beginning of the project. Neither a create response nor a continue response reports whether the turn was stored. The next continue request is what reveals it.